# Issue triage: three reports closed as expected behavior

All three reports concern Claude Managed Agents with async tools (beta, header `managed-agents-2026-04-01`) in a cloud environment, where the agent starts scripts that make tool calls.

**Report 1: "A command ran in another script's directory."**

One script ran `cd /workspace/backend`, and a second script later ran `make` without changing directory. A thread has a single shell for all of its scripts, so the working directory and environment variables can carry across them. They can also disappear, since the shell can restart at any time. Resolution: make the command self-contained.

```bash
cd /workspace/frontend && make
```

**Report 2: "Cleanup ran before the deploy that was issued first."**

The deploy call was waiting for a confirmation, and such a call doesn't hold the shell, so the later cleanup went ahead. Had the deploy already been running, the server could have delayed the cleanup until it ended, regardless of which script issued either call. Resolution: issue the cleanup after the deploy's result comes back.

**Report 3: "A small script was ended for memory, and an archive is truncated."**

The memory limit covers a thread's open scripts as a group, counting each script, its data and its open calls. It can drop while other threads or sessions use a lot of memory. Beyond the limit, the server ends one or more scripts and closes their open calls, and the agent gets an error. The script that pushed usage over isn't always the one ended. The server also ends that script's running command and the command's background processes without cleanup, exactly as when the agent ends a script, which can leave partly written files or locks. Resolution: write to a temporary name and rename on success.

```bash
tar -czf out.tmp data/ && mv out.tmp out.tar.gz
```